During a provider outage, a scheduled task run may complete on a different model while a Code session on the same device stays on the failing one. Both results are correct behavior. After an overload report, a server error, or a response that the model doesn't exist or isn't allowed, only certain work moves: scheduled task runs, project chats, and the remaining chats and tasks in a project with a project chat. Other chats, tasks, and Code sessions don't change models. This is how Claude Desktop on third-party (3P) handles overloaded models from version 20.10192.0.